**My MCP Inspector login dies with "Issuer mismatch in authorization server metadata". We use Microsoft Entra ID. Is the Inspector broken?**

No, that error is a deliberate check. During OAuth discovery, the MCP Inspector fetches the authorization server's metadata and requires its `issuer` field to equal the URL the metadata was fetched for, as RFC 8414 §3.3 specifies. When the two differ, discovery fails with `Issuer mismatch in authorization server metadata`.

Some providers publish a non-matching issuer on purpose. Microsoft Entra ID's multi-tenant `organizations` and `common` endpoints are an example: their metadata names a `{tenantid}` template as the issuer, so it doesn't equal the fetched URL. If you trust that authorization server, the per-server **Skip issuer metadata validation** setting under Server Settings → OAuth Settings relaxes this discovery check.